**What a Claude Code mod's code can reach by itself**

Code in a Claude Code mod's hooks module can parse an address with `URL`, encode text with `TextEncoder`, and use `AbortController` or `crypto.subtle`, because standard JavaScript and web APIs are present. It cannot use Node.js APIs or timer globals like `setTimeout`, and it cannot open a file or a network connection by itself. To touch files, start processes, or make requests, a hook has to go through `$`, the first argument it is given, which is called the mods API. Whatever it does there carries the permissions of the person who is running Claude Code.